**Preamble suppression by instruction or XML tags**

Preamble suppression keeps introductory phrases out of Claude's response. It used to rely on prefill, a partial assistant message, which Claude 4.6 and later models and Claude Mythos Preview reject on the last assistant turn with a 400 error. One replacement is a system prompt line:

```text
Respond directly without preamble. Do not start with phrases like 'Here is...', 'Based on...', etc.
```

Another is directing Claude to write its output within XML tags. An occasional preamble can still slip through, and post-processing can strip it.